Hiding thinking summaries from users doesn't protect an app from timing out during Claude's long reasoning when a certain gateway path is involved. The Claude API holds a stream open during thinking with events that contain no text, such as empty `thinking_delta` events. If something between the API and the client removes them, extended thinking can outlast the client's timeout. That removal happens on the OpenAI-format routes of the LiteLLM gateway, for instance `/chat/completions`.